**Briefing for general counsel: the `aia-generation` skill**

**What it does.** This skill belongs to the ai-governance-legal plugin in Anthropic's GitHub repository anthropics/claude-for-legal. It runs an AI impact assessment, moving from structured intake and risk analysis through regulatory classification per regime and a policy consistency diff to a recommendation with conditions. The plugin describes every output as a draft for attorney review, not a legal conclusion.

**What it depends on.** The skill reads the team's practice profile at `~/.claude/plugins/config/claude-for-legal/ai-governance-legal/CLAUDE.md`. The section `## Impact assessment house style` holds the company's assessment triggers, the structure template taken from the team's seed assessment, the typical depth, and who signs off.

**How it proceeds.** Claude is directed through seven steps. It confirms that the house style is populated, picks the fast or full risk track from governance tier and use case characteristics, and holds a conversational intake. It then classifies the system under each regime in scope, covering tier, prohibited-practice exposure and applicable obligations with primary sources cited. Finally it writes in house style, diffs against the AI policy commitments, and delivers the output.

**When no assessment is due.** If the house trigger is not met and none of the skill's five standing checks applies, Claude is to say that a full assessment does not look necessary and to supply a one-paragraph record for the file explaining why, in case anyone asks later.

**Its jurisdictional limit.** The assessment applies the regimes listed under `## Regulatory footprint`. The skill cautions that AI rules, risk classifications and deployment obligations differ materially across jurisdictions and move fast. If the system is or will be deployed elsewhere, or choice of law is in question, the analysis may not apply as written and should be re-run or the footprint expanded.